Moving protected health information (PHI) into its own workspace does not make it acceptable inside a Claude Platform organization confirmed as PHI-free for Enterprise Frontier Safeguards (EFS, in beta). Those workloads belong in a different organization, one that doesn't get EFS. The confirmed organization is also unable to enable HIPAA readiness. Both restrictions come from the no-PHI record, which Anthropic keeps after the confirmation in the Verification Portal and which applies organization-wide.